**Reporting a vulnerability found in anthropics/claude-code-playground**

The GitHub repository anthropics/claude-code-playground is maintained by the Anthropic DevRel team and collects Claude Code setups, skills and demos. Its security policy, kept in the file SECURITY.md, tells a researcher where a security finding should go. The steps below follow that policy.

1. **Know what the repository is.** The policy describes the contents as sample code, demos and configuration examples that are provided as-is, without support. It also states that the repository is not an official Anthropic product.

2. **Validate the finding.** The policy's request concerns "any validated vulnerability", so the reporting route it names is meant for a problem that has been validated.

3. **Leave the public issue tracker out of it.** Anthropic asks that the vulnerability not be reported in a public issue.

4. **Use the HackerOne submission form.** According to the policy, Anthropic's security program is managed on HackerOne, and validated vulnerabilities should be reported through the HackerOne submission form at https://hackerone.com/4f1f16ba-10d3-4d09-9ecc-c721aad90f24/embedded_submissions/new.

5. **Consult the bounty guidelines.** The guidelines for Anthropic's Bug Bounty Program are on its HackerOne program page, https://hackerone.com/anthropic.

Two HackerOne addresses are therefore involved, and each has its own job. The submission form receives the report itself, while the program page holds the Bug Bounty Program guidelines.